Some tasks come around rarely but are heavy to prepare: files have to be gathered, tools explained, and different requirements coordinated before Claude can begin. Quarterly board presentations, product launches and market analyses are examples. Low frequency is no reason to rebuild that setup by hand each time. A skill, Claude's way of packaging an approach and its materials, removes the setup burden by holding all the pieces ready for the next time the work comes up.